On Friday afternoon, an event planner named Hana noticed that Claude had offered, in a card only she could see, to draft a vendor checklist. She left it for later, and on Monday she wants the checklist after all.

That card was a private suggestion, the one-person offer that Claude Tag posts in a Slack thread with **Yes, do it** and **No thanks** buttons. Each private suggestion expires after a day, so Friday's offer can no longer be accepted. Hana can still get the work done by @-mentioning Claude in the same thread and stating the request herself:

```text
@Claude draft the vendor checklist for this event
```

Once the day has passed, a mention in the thread is the way to have Claude take on the task it had suggested.